Every new hire on a travel booking site's backend team gets the same onboarding chore: copy the itinerary-formatting instructions from a teammate's laptop and paste them into their own agent. The team lead wants to publish the package once and have everybody use it.

Packaged as an Agent Skill (a directory with `SKILL.md` and any bundled files), those instructions can be distributed with the Skills API on Claude Platform. The Skills API has endpoints for upload, versioning and management, and its distribution is workspace-scoped. Once the lead uploads the itinerary Skill through the API, it is available to all members of that workspace, so the copying stops.

One exception matters if the company changes where it runs Claude. Sharing works differently on Claude Models on Google Cloud (Anthropic managed), so the workspace-wide behavior described here should not be assumed there.